Typed exceptions are the Claude API SDK's means of handling errors in application code. The API itself returns HTTP status codes, a structured error response and request IDs. An invalid beta name in the `anthropic-beta` header, which enables experimental features, displays all three: the status is `400`, the JSON body contains an `error` object with `type` and `message`, and a `request_id` such as `req_011CcnGfC9fELffo2EALu4Wd` identifies the request.